**The three session retention keys and keeping some users' sessions**

`chatSessionRetentionDays`, `taskSessionRetentionDays`, and `codeSessionRetentionDays` set the idle periods after which Claude Desktop on third-party (3P) deletes chats, tasks, and Code sessions. To keep some users' idle sessions, for example under a legal hold, change all three for those users in the source that their devices get their configuration from. If the configuration has `coworkSessionRetentionDays`, the earlier name of `taskSessionRetentionDays`, change the value under that name. If it has both names, change both values. Other deletions continue, such as those made by users and by Claude Code's own cleanup.